**Why a streamed request's span is missing the reply text**

Suppose content mode is on (`traces.content_mode` set to `content`), yet the OpenTelemetry span for a streamed Claude request shows token usage and a stop reason with no `gen_ai.output.messages`. That is the expected result for this call in the Claude Python SDK, which hands back raw events:

```python
content_client = anthropic.Anthropic(open_telemetry={"traces": {"content_mode": "content"}})
events = content_client.messages.create(
    model="claude-sonnet-5-5",
    max_tokens=200,
    messages=[{"role": "user", "content": "Why is the sky blue?"}],
    stream=True,
)
```

Output content appears for a stream only when the SDK builds up the final message, and the one method that does so is `messages.stream()`. These spans are in beta and their attributes can change between versions.